Someone writing the dependency list for a Python app that uses Claude might look for a bracketed add-on for every cloud. The AWS and Google Cloud integrations of the Anthropic Python SDK do work that way, through the `bedrock`, `aws`, `vertex` and `google_cloud` extras. One platform needs no brackets at all, since `pip install anthropic` already includes it: Microsoft Foundry.